**My plan: open the Claude Console, generate a fresh key for each app, and point them at Claude Platform on AWS using our existing workspaces. Sound right?**

Two parts of that need to change. First, your existing workspaces won't be there. Nothing from a first-party Anthropic organization transfers to Claude Platform on AWS, whether API keys, workspaces or Claude Console settings, so you create new workspaces in the new organization. Second, the Claude Console is the wrong place for keys. On Claude Platform on AWS, an application authenticates either with AWS credentials (IAM, using SigV4 request signing) or with an API key generated in the AWS Console. Pick one of those two methods for each app and switch it over once its new workspace exists.